A developer building a productivity app faces a design question: hundreds of customers will each connect their own chat account, and the agent must use the right person's login every time. The Vaults docs page for Claude Managed Agents shows a pattern for such per-end-user agents, as summarized in the example bank of the launch-your-agent skill, collected 2026-06-14. Vaults hold per-end-user credentials.

The pattern has two parts. Create one vault per end user, and store `external_user_id` in metadata. The docs illustrate it with a made-up example, "Alice's Slack digest." For a hands-on treatment, the bank lists the CMA_operate_in_production tutorial, which teaches vaults for per-end-user credentials together with MCP toolsets, webhooks and resource lifecycle.